**Adding the MCP Apps skill with a clone and a copy**

If you would rather skip the Claude Code `/plugin` commands and the Vercel Skills CLI, an AI coding agent can still gain the ability to scaffold MCP Apps, the Model Context Protocol's interactive UI applications, through a folder copied into its skills directory. The folder comes from this repository:

```bash
git clone https://github.com/modelcontextprotocol/ext-apps.git
```

After cloning, the path to copy is `ext-apps/plugins/mcp-apps/skills/create-mcp-app`, and that folder of instructions and resources is the `create-mcp-app` skill.